# How to use a short-term API key with the Python SDK on Claude Platform on AWS

These steps set up `AnthropicAWS`, the beta Python client for Claude Platform on AWS, with a short-term API key. Such a key is a time-limited bearer token generated from AWS credentials.

**1. Create a virtual environment where Python is externally managed.** With Homebrew Python on macOS, or another externally managed environment, `pip install` can stop with a PEP 668 `externally-managed-environment` error. Activating a virtual environment first avoids it:

```bash
python3 -m venv .venv && source .venv/bin/activate
```

**2. Install the SDK with its AWS extra.**

```bash
pip install -U "anthropic[aws]"
```

The token generator is a separate library from AWS. Its installation steps are in the README of the GitHub repository `aws/token-generator-for-aws-external-anthropic-python`.

**3. Generate the token and give it to the client.** The token goes in `api_key`, exactly where a key from the AWS Console would go. Both halves appear together here, although short-term keys are meant for setups where a separate process makes the calls:

```python
from token_generator_for_aws_external_anthropic import TokenGenerator
from anthropic import AnthropicAWS

token = TokenGenerator(region="us-west-2").get_token()

client = AnthropicAWS(api_key=token, aws_region="us-west-2")
```

**4. Work out the expiry.** Tokens last 12 hours by default. The actual lifetime is limited by whichever is shortest: the duration you request, the time left on your AWS credentials, or 12 hours.

**5. Renew it yourself.** The SDK never refreshes a short-term key. After expiry, generate another token and build a new `AnthropicAWS` instance with it.